**I'm writing a script to locate the Claude Code session folder for a given project. How are the names under `projects/` built? One of my very deeply nested repos doesn't match what I compute.**

Start from the absolute working directory and swap every character that isn't a letter or digit for `-`. The path `/Users/me/proj` turns into `-Users-me-proj`, with the leading slash becoming a dash too. Sessions from the Claude Agent SDK are stored by the same rule.

The deeply nested repo has probably hit the length rule. When the converted name runs past 200 characters, Claude Code truncates it and appends a hash, so an exact comparison fails. List `~/.claude/projects/` (or `$CLAUDE_CONFIG_DIR/projects/` if that variable is set) and match on the first 200 characters of the converted name.